`issuer_url` on an Anthropic federation issuer needs to agree with SPIRE Server's `jwt_issuer` setting, which supplies the `iss` claim in each JWT-SVID (SPIRE's signed workload token). A difference between those two URLs is the most common SPIRE-side reason a Workload Identity Federation exchange for the Claude API fails. If the issuer is registered as `https://oidc-discovery.prod.example.com`, a decoded token's `iss` should show that same URL.